At a weekend hackathon, a pair building a group-getaway organizer for iOS 27 has an API key in an environment variable and no reply from Claude yet. They want the shortest Swift path from a prompt to printed text before they design any screens.

Claude for Foundation Models, the beta package that connects Claude to Apple's Foundation Models framework, needs four steps: build the model, open a session, await a response and print it.

```swift
import FoundationModels
import ClaudeForFoundationModels

let model = ClaudeLanguageModel(
  name: .sonnet5,
  auth: .apiKey(ProcessInfo.processInfo.environment["ANTHROPIC_API_KEY"] ?? "")
)

let session = LanguageModelSession(model: model)
let response = try await session.respond(to: "Plan a 4-day trip to Buenos Aires.")
print(response.content)
```

The answer is in `response.content`. The key is read from `ANTHROPIC_API_KEY` and suits development, while a shipped app uses App Attest or a proxy on its own back end.